A strategist needs a one-page summary for a meeting tomorrow morning, and the design team is booked for the week. She worries that anything she makes herself will look off-brand.

Brainlabs, a media agency, built a brand skill for this kind of output as part of its Claude Cowork deployment. A skill is a reusable automation in the company's library, and this one produces presentation decks, social graphics and one-pagers that stay on-brand without a designer in the loop. Anthropic's case study names it as one of two skills Brainlabs invested in heavily, alongside its SEO audit skill. At Brainlabs, a strategist in her position would use the brand skill to produce the one-pager, and the same skill covers a deck or a social graphic when those are what the day calls for.